Suppose an administrator wants to use a Claude Desktop setting that the organization's current Group Policy template doesn't list but a newer one does. Existing GPOs and profiles made from the older template continue to function, yet the new setting stays unavailable until the template is swapped. For a Group Policy central store, the fix is to overwrite `Claude.admx` and `en-US\Claude.adml` with the files from the new ADMX template.